**Can Claude Code make an animation, and why can't I run it in my terminal?**

*Someone showed me an animated explainer made with `/motion`. It isn't working in my terminal session. What am I missing?*

The terminal isn't supported. `/motion [brief]` is a skill bundled with Claude Code that makes a new animation from your brief as a Claude Motion artifact:

```
/motion an explainer of how our deploy pipeline works
```

It is available in local sessions in the Desktop app and in Anthropic-hosted cloud sessions, but not in the terminal or IDE extensions. It also requires Claude Code v2.1.323 or later and a Team or Enterprise account where the Motion template is available.